A hotel's front desk lead, Hassan, is describing the check-in routine and is about to skip the odd cases, such as tour groups arriving before their rooms are ready, to keep things short. The `/process-doc` skill in Anthropic's Operations plugin advises the opposite. One of its tips is "Include the exceptions", and the reason it gives is that "Usually we do X, but sometimes Y" is the most valuable part to document. Hassan should therefore tell Claude both halves: usually guests are checked in on arrival, but sometimes a group comes early and is handled differently. The skill's template for a standard operating procedure (SOP) has a place for these cases, a table called Exceptions and Edge Cases that pairs each scenario with what to do.